The internal tools developer at an architecture studio maintains a dashboard that gathers activity from each service the studio uses. Claude is the missing tile. The studio reaches Claude through Claude Platform on AWS, and the developer wants to pull activity records with a script like any other feed.

The Compliance API's Activity Feed is the endpoint to call:

```
GET /v1/compliance/activities
```

It became available on Claude Platform on AWS on June 9, 2026. On that platform, an IAM action governs who may call it, and the one that authorizes the Activity Feed is `ListComplianceActivities`. The setup has two steps: allow `ListComplianceActivities` for the identity that the dashboard's script runs under, then have the script send the GET request and load the returned activities into the new tile.